**Pre-release checklist for a Go service that uses programmatic tool calling**

Programmatic tool calling is the Claude API feature that a tool opts into through the `AllowedCallers` field of `anthropic.ToolParam`. Four checks cover the places where a service built on the Anthropic Go SDK has to get the details right.

1. **The tool list has both tools.** `AllowedCallers` takes a slice of strings, such as `[]string{"code_execution_20260120"}`. Confirm that `Tools` also declares the code execution tool, `CodeExecutionTool20260120Param`, alongside the tool that sets the field.

2. **The response handler looks for `ToolUseBlock`.** That is the block type in which a pending call to such a tool arrives.

3. **The next request names the container.** After a pending call, the container id has to travel back in the `Container` field, through the `OfString` side of the union. Without it, the API rejects the request. The id is available as `response.Container.ID`, which is `""` when the response has no container.

```go
id := response.Container.ID

next := anthropic.MessageNewParams{
    Model:     "claude-opus-5-6",
    MaxTokens: 16000,
    Container: anthropic.MessageCreateParamsContainerUnion{OfString: anthropic.String(id)},
    Tools:     tools,    // tool list built by your code
    Messages:  messages, // last user message: tool_result blocks only
}
```

4. **The answering user message is only `tool_result` blocks.** A text block placed beside the results, such as a reminder or a new instruction, breaks this rule. Any helper that appends text to every outgoing user message must skip the request that answers a pending programmatic call.

Checks 3 and 4 concern the same request, so a single test that inspects the second call's parameters can verify both of them.